**How a connector's setup suppresses Continue with Claude**

**Continue with Claude**, the beta sign-up option that Claude presents when someone adds your connector, depends partly on the connector itself. Claude omits the dialog box in three connector-related cases. First, the connector shows a form in Claude before connecting, such as a region picker, a server URL field, or some other required field. Second, the person added your server as a custom connector. Third, the connector's button says **Reconnect** or **Re-authorize**, which can happen after a connection fails.